**Writing a cleanup script for stale tunnels: which API, which auth?**

*I want to enumerate our MCP tunnels and retire unused ones. I have an Admin API key handy.*

Use the Tunnels REST API at `/v1/tunnels`, but leave the key aside. The API lists and archives tunnels, which covers your script, and it also creates tunnels, registers CA certificates, and reveals or rotates the tunnel token. Admin API keys are not accepted on any of its endpoints, listing included. Each call needs an access token obtained through Workload Identity Federation (WIF) that has the `workspace:manage_tunnels` scope. This applies to MCP tunnels on Claude Platform, where the feature is in research preview. A tunnel in Claude Enterprise has its own tunnel credentials.